**Exposing existing application functions to Claude**

An application usually has the useful logic already written, and the job is to let Claude request it. Demo code often fakes that logic with a fixed value:

```typescript
const getWeather = (city) => `${city} today: 34F, snow flurries`;
```

Real tools point at the application's actual functions instead. In TypeScript, each function is given a name, a description, an input schema written in Zod (a library for declaring and validating data shapes) and a `run` function that calls it. This per-function wrapper is a `betaZodTool()` definition, used with the Claude SDK's tool runner, which is in beta.